**Base64 in a trace helps nobody**

Encoded image data pasted into an eval trace inflates the file and displays as noise. Replacing it with only `<[binary: 12kB]>` loses the content, which is acceptable solely when the payload isn't worth keeping. When hill-climbing a Claude-powered app, the better choice preserves a report thumbnail and a file the analyzer subagent can open: insert `![](<path from flow root>)` for an image, or a link for other binaries, at the spot in the turn where it occurred, and write the payload to a sidecar file.